Configuration and network requirements are two separate topics for the Claude Enterprise MCP tunnel stack, the containers that connect private Model Context Protocol (MCP) servers to claude.ai. Configuration covers proxy settings and chart values. Network requirements cover hostnames, ports, and forward proxy settings, since the stack needs outbound connections and is able to reach Anthropic through an HTTP forward proxy.